An older contract or memo whose file name ends in `.doc` needs one step before Claude can help with it in Word: saving it in the `.docx` format. Until that is done, the file counts as a legacy document, which the add-in lists among the things it does not run on. Conversion to `.docx` is therefore the prerequisite for using Claude for Word on such a file.